**We don't have someone watching the console around the clock. Can self-hosted Claude Managed Agents halt risky agents by itself rather than only reporting them?**

Yes. Risk detection, the feature that checks agents' recent sessions for risks, has an automatic pause option called **Auto-pause**. You enable it separately: on the **Risk detection** page in your server's console, click **More actions**, turn on **Auto-pause**, and confirm.

Weigh the effect before you confirm. Pausing an agent stops all of its running sessions, blocks new ones, and ends the sandboxes of all its sessions, and those sandboxes don't return on resume. An administrator brings a paused agent back by clicking **Resume** on that agent's page.